The `k12-lesson-differentiation` skill, published in Anthropic's `anthropics/k12-teacher-skills` repository, turns one lesson into versions for students below, at and above proficiency level. On the below-tier worksheet, it tells Claude to number tasks without scaffold-level labels, meaning labels that show how much support each task carries. Its example of what to avoid is "Task 1 (Scaffolded) / Task 2 (Guided) / Task 3 (Independent)". The stated reason is that "a student who sees these labels knows they are on the easier version."